`"is_error": True` marks a failed call in a `tool_result` block, and `content` then carries the error message. In a Python loop where Claude Fable 5.1 batches several tool calls, a missing file is reported this way:

```python
tool_results.append(
    {
        "type": "tool_result",
        "tool_use_id": block.id,
        "content": f"File not found: {path}",
        "is_error": True,
    }
)
```

Here `block` is a `tool_use` block from `response.content`. The client builds one result for every such block, successful or failed, and sends all of them to the Claude API in one user message.